**Key replacement: the three steps for a departing key creator**

Key replacement is the part of Claude Enterprise offboarding that deals with Admin API keys the leaver created. It is needed because a secret keeps working for whoever has a copy.

1. Create replacement keys.
2. Switch each integration over to them.
3. Delete the old keys.

Removing the person from the organization does not take the place of these steps, since the keys belong to the organization.